Two colleagues with Macs log in to the same build server over SSH and run Claude Code there. Fatima uses iTerm2 and Jonas uses the macOS Terminal.app. Both run `/copy`, and neither finds the text on the local clipboard.

Over SSH and outside tmux, Claude Code sends copied text to the terminal as an OSC 52 escape sequence, and the terminal decides whether to put it on the clipboard. Some terminals don't act on it.

Fatima can fix this with a setting. iTerm2 ignores OSC 52 until she turns on **Settings > General > Selection > Applications in terminal may access clipboard**.

Terminal.app doesn't support OSC 52. Jonas can instead hold `Fn`, its native-selection key, while dragging over the text, and then copy with `Cmd+C`.